Opus and Sonnet, meaning the Claude models of those names at the time of the Claude Cookbook guide "Retrieval augmented generation" (published July 2, 2024), differed in how they handled a tool call with missing information. According to a reference answer in the guide's evaluation set, Opus was more likely to ask for clarification or for the missing information. Sonnet was more likely to infer or assume the missing parameters. Both are tendencies, and they describe the models of that period.